**How do I show an expand button in my MCP App only when Claude can expand it, and tighten the layout when space is short?**

Read `app.getHostContext()` in the view's script, where a view is one rendered instance of your UI. Hide the button when `availableDisplayModes` lacks `"fullscreen"` or `displayMode` is already `"fullscreen"`. This TypeScript also applies a compact layout under 600 pixels. It needs `<button id="expand">` in the view's HTML and `@modelcontextprotocol/ext-apps` 1.4.0 or later, which the `app.addEventListener` call requires.

```ts
import { App } from "@modelcontextprotocol/ext-apps";

const app = new App(
  { name: "example-app", version: "1.0.0" },
  { availableDisplayModes: ["inline", "fullscreen"] }
);
const expandButton = document.querySelector<HTMLButtonElement>("#expand")!;

function layOut() {
  const context = app.getHostContext();
  const size = context?.containerDimensions;
  const canExpand = context?.availableDisplayModes?.includes("fullscreen") ?? false;
  expandButton.hidden = !canExpand || context?.displayMode === "fullscreen";
  document.body.classList.toggle("compact", !!size && "width" in size && size.width < 600);
}

app.addEventListener("hostcontextchanged", layOut);

await app.connect();
layOut();
```

`layOut` runs after the connection and again on each `hostcontextchanged` event. The button still needs a click handler that calls `app.requestDisplayMode({ mode: "fullscreen" })`.